Solar installers upload a month of panel readings to an analysis service, where `claude-opus-5-6` works on them with server-executed tools. The service's developer wrote the tool loop by hand with the Claude API's Go SDK and rebuilds each request from the same four fields: model, token limit, messages and tools. Is anything else needed when a request is sent again?

Possibly one thing. A response from the Messages API can have a container, and once one does, that container's ID belongs on every later request. The rule covers the re-send after a `pause_turn` stop (`anthropic.StopReasonPauseTurn`, returned when a server-side tool reaches its iteration limit), and it covers the request that carries tool results as well.

So keep a variable outside the `for` loop, record the ID from the first response that has a container, and include it in each subsequent `client.Messages.New` call.